A telecom consultant helping a school district move onto Zoom Phone wants a read-only report of the numbers that were ported over and the district's SIP setup. Which permissions does the report need? The granular scopes reference in the Zoom plugin for Claude (`partner-built/zoom-plugin` in anthropics/knowledge-work-plugins) maps Zoom API endpoints to OAuth scopes, and its Zoom Phone Settings group lists four read endpoints that fit:

```
List ported numbers:         phone:read:list_ported_numbers
Get ported numbers details:  phone:read:ported_number
List SIP groups:             phone:read:list_sip_groups
List BYOC SIP trunks:        phone:read:list_sip_trunks
```

Each takes the `:admin` or `:master` suffix, as in `phone:read:list_sip_trunks:admin`. Two spellings deserve attention: the details call uses the singular `ported_number`, and the BYOC trunk scope does not contain the letters BYOC, only `list_sip_trunks`.